AI School by MakeBox, a plugin in the Claude marketplace, provides more than its lessons on AI subjects. According to its listing, three further things come with it: project scaffolding, reviewed answers and requests to a human teacher. The scaffolding is help with starting a learner's own AI project, and the requests let a learner put a question to a person who teaches at the school.